`mcp_server_url` and `secret_name` are the keys that identify credentials within a Claude Managed Agents (beta) vault: the first for MCP credentials, the second, an environment variable name, for `environment_variable` credentials. Each key must be unique among the vault's active credentials, and an attempt to create a duplicate returns a 409. Both keys are also immutable. Changing either one means archiving the credential and creating a new one.